**`getLinuxGlobPatternWarnings()` and write patterns in srt**

`getLinuxGlobPatternWarnings()` reports filesystem entries that need attention when Anthropic Sandbox Runtime (srt) runs on Linux. It names every write entry holding `*`, `?`, `[` or `]` that is not marked literal, and every read entry whose pattern is skipped, whether or not the entry is applied as a path. On Linux `allowWrite` and `denyWrite` take no patterns, so a pattern beneath a folder whose name has those characters is skipped there.

```ts
SandboxManager.getLinuxGlobPatternWarnings()
```